**Anthropic headers for listing agent versions on Bedrock**

*Question:* Which Anthropic-specific headers does the Bedrock call for agent versions take, and what values would I send?

*Answer:* List Agent Versions on Amazon Bedrock, the beta Managed Agents endpoint `GET /anthropic/v1/agents/{agent_id}/versions`, accepts two, and both are optional. The `anthropic-version` header is a string. The `anthropic-beta` header is an array of `AnthropicBeta` values. Anthropic's curl example for this endpoint sends both:

```bash
-H 'anthropic-version: 2026-10-21' \
-H 'anthropic-beta: managed-agents-2026-04-01'
```

The two dates differ and are easy to swap by accident. The version value is `2026-10-21`, while the beta value is `managed-agents-2026-04-01`. Authentication in that example is handled separately, with AWS SigV4 signing and AWS credentials.